**Only a Tunnels API key leaked, and no tunnel token did. Surely our three research preview MCP tunnels in Claude Enterprise can keep their Beta tokens?**

They can't. Once an Owner has revoked each active key through **Manage keys** under **Tunnels API** on the **Tunnels** page, an exposed key means treating each tunnel's **Beta token** as exposed too. An Owner rotates the token, which disconnects the tunnel clients that use it, and contacts your Anthropic account team.

Look at each tunnel's banner as well. A tunnel marked "This is a beta tunnel" follows the beta tunnel steps instead: an Owner removes the custom connectors that point at the tunnel domain and archives the tunnel, and you notify Anthropic. Archiving is permanent. Finish by checking each tunnel.